An online furniture store has thousands of products that need fresh descriptions. Nobody is waiting at a screen for them, yet the developer's script sends one Claude request after another and pays full price for each. She wants the same work done for less money and can accept a delay.

The Message Batches API on Claude Platform fits this job. It takes ordinary Messages API requests, grouped into one batch sent to `POST /v1/messages/batches`, and processes them asynchronously, meaning the answers are collected later instead of returned in the same call. Batched requests cost 50% of standard prices, and that reduction covers all token usage. In the Python SDK, she submits the product requests through `client.messages.batches.create(requests=[...])` and reads the descriptions afterward with `client.messages.batches.results(message_batch.id)`.